A cost dashboard that shows $186 and $42 for a developer's Claude Code day, when the raw values are 186 and 42 in USD, overstates the spending a hundredfold. The correct readings are $1.86 and $0.42, because the numbers count cents. The Claude API's beta Claude Code Usage Report (`GET /v1/organizations/usage_report/claude_code`) states each model's estimated cost in minor currency units, so divide USD values by 100. The field concerned is `estimated_cost.amount` within `model_breakdown`.